**Our security automation can call HTTP endpoints, but our analysts mostly work in cloud storage. Which route is accepted for answering a Safety Case?**

Both are accepted in Enterprise Frontier Safeguards (beta). One option is to write a response file to the bucket that holds your Safety Cases. The other is to send a single request through the Safety Cases API, which is in beta and available on select platforms.

Pick one route per Safety Case. Anthropic counts the first response, so if an analyst writes a file and your automation also calls the API for the same Safety Case, only the first one counts. A response also closes the Safety Case and can't be changed, so a second answer can't correct the first.